A value of `"session_deleted"` in a Claude API response on Amazon Bedrock marks the confirmation that a Managed Agents session was permanently deleted. It appears in the `type` field. To find out which session was removed, read the string in `session_id` beside it, and avoid the deprecated `id`. Both `type` and `session_id` belong to `BetaManagedAgentsDeletedSession`, the object that the beta Delete Session (Amazon Bedrock) endpoint returns.